The first run of a newly designed agent needs an input, and it takes one from the founder's own test cases: the first case feeds the v0 run, while every other case is kept in reserve. These cases come out of the founder interview, at question Q2b. Anthropic's launch-your-agent skill, which walks a founder through building on Claude Managed Agents, gathers them in the `evals/` folder.